**Is there a larger window than the default?**

A developer planning long-context work may look for a way to raise the context limit above its starting size. With Claude Opus 5 no larger size exists, because 1M tokens is both where the context window starts and where it tops out. The model reasons, calls tools and follows instructions consistently across that full span.